`chat_`, `claude_code_` and `claude_design_` are prefixes for optional per-product fields in the Claude API's Get Activity Summaries response (`GET /v1/organizations/analytics/summaries`, Claude Enterprise plan, `read:analytics` scope). They count users with activity in claude.ai chat, Claude Code and Claude Design. Each prefix has three fields ending in `daily_active_user_count`, `weekly_active_user_count` (7-day rolling window) and `monthly_active_user_count` (30-day rolling window), for example `claude_code_daily_active_user_count`. The response omits them while the per-product breakdown is not enabled for the organization.